To have Claude read a status page as it stands now, not a cached copy, a Python SDK request adds one key to the web fetch tool definition:

```python
client = anthropic.Anthropic()

response = client.messages.create(
    model="claude-opus-5-6",
    max_tokens=4096,
    messages=[{"role": "user", "content": "Get a fresh copy of https://example.com/status"}],
    tools=[{"type": "web_fetch_20260309", "name": "web_fetch", "use_cache": False}],
)
```

That key is `use_cache`, written as `"use_cache": false` in raw JSON. It works on `web_fetch_20260309` or later and defaults to `true`. The fresh fetch costs extra latency, and Azure-hosted Microsoft Foundry deployments have no cache bypass.